Three days after submitting his library-catalog MCP connector to the Claude directory, Owen is keeping a spreadsheet of guesses about where it stands. A colleague keeps asking whether Anthropic has said anything about it.

He can drop the spreadsheet. After submitting an MCP connector, the author tracks its review status and reviewer feedback by managing their directory listing.

Knowing the process helps Owen read what he sees there. Anthropic scans a submitted server automatically for policy compliance and, by default, approves it as a Community connector, which the author then publishes. A listing flagged as highly useful to Claude users may be escalated to the slower Verified review. One message comes separately: if a connector in Verified review needs sign-in, a reviewer emails the author to ask for test access.